Auditing file quality, capturing session learnings and keeping project memory current are the three tasks handled by one Claude marketplace plugin built around CLAUDE.md files, the files in which a project's memory is kept. A developer who wants tools to maintain and improve them will find that plugin under the name CLAUDE.md Management, at the address claude.com/marketplace/plugins/claude-md-management.